After a camera-rental shop's assistant named the wrong battery for a lens-and-body kit, the developer wrapped it in a loop. The backend now opens a second session for each reply, asks whether the first answer was right, and requests a new one if not.

For an agent on Claude Managed Agents (beta) that answers one question at a time, this client-side second pass is discouraged. That covers a re-check loop, another session or another model call that checks the answer, votes on it or asks for a different one. The advice holds however much accuracy matters, because each extra pass multiplies the cost of every answer.

The better fix is inside the agent: give it the equipment manuals and tools it needs, tell it in the `system` prompt to check its work before replying, and raise effort through `model: {"id": ..., "effort": ...}`. Checks in application code that call no model remain fine.